A pull request arrives on a reusable spreadsheet-cleaning package that many companies install and that calls Claude to normalize messy columns. To support the `anthropic` Python SDK 1.x quickly, the contributor added two lines to the package's `__init__.py` that redirect `httpx` for everyone who imports it.

Those lines call `httpx2.alias_httpx()`, and they should be rejected. The function makes `import httpx` resolve to `httpx2`, the fork that SDK 1.x uses, for the whole process. It is for applications only, and a library should never place it on its import path on behalf of its users.

A library edits its own imports instead. Where a module uses `httpx` only for the SDK, one line changes:

```python
import httpx2 as httpx
```

A module that also reaches other services with `httpx` imports both and switches only the SDK-bound objects to `httpx2`.